`disableAutoUpdates`, `releaseChannel`, `autoUpdaterEnforcementHours` and `autoUpdaterIdleRestartHours` are app-behavior keys that reach beyond themselves in a Claude Desktop managed profile. In version 18.19841.0 or later, setting any one of them makes the app take these keys from the profile alone, ignoring the local configuration, a bootstrap server and the Enterprise Admin Console: `disableAutoUpdates`, `releaseChannel`, `updateViaUpdatesHost`, `egressProxyUrl`, `egressProxyPacUrl` and `relaunchEnforcementHours`.